**Enterprise Frontier Safeguards** is the option to select while creating a new workspace when an organization has Legacy ZDR (Zero Data Retention) on Claude Platform on AWS or on Claude Models on Google Cloud (Anthropic managed). A new workspace is how those organizations turn on this beta offering, abbreviated EFS. Coverage begins when the configuration takes effect. Traffic from before that point isn't covered, and data written earlier remains in its original location until it expires.